An owner who prefers Notion or Canva but has not connected it receives the HTML visual artifact instead, along with a statement of the reason. With the connector in place, a Notion page goes to a named destination without overwriting anything, while a Canva Doc is created fresh on each run, carries the date in its name, and shows tables as lists. Owners who chose docx or md get a DOCX or markdown file. The content is identical across these forms, as specified by the `tax-prep` skill in Anthropic's small-business plugin.